**I'm writing a routing table for our Amazon Bedrock client. Which Claude models are restricted to a single endpoint?**

Put four models on that list: Claude Fable 5.2, Claude Mythos 5.2, Claude Opus 5.6 and Claude Sonnet 5.6. Amazon Bedrock serves each of them only through its `bedrock-runtime` endpoint, so route all four there.

Two of the rows deserve a comment in your table. For Claude Opus 5.6 and Claude Sonnet 5.6, the restriction holds unless Anthropic's docs add Mantle, so recheck those two later. For all four models, read the `bedrock-runtime` endpoint's documentation page too, because it lists the features that endpoint lacks.